**Scripting onboarding for a Claude Platform organization**

*Our onboarding script should invite new engineers to our Claude org and deal with keys. Which API do I use, and how does it authenticate?*

That work belongs to the Admin API, Claude Platform's API for organization management. It handles member management, invite management and key management. Start with the guide at `https://platform.claude.com/docs/en/manage-claude/admin-api.md`, which explains those three areas and answers your second question too, since Admin API authentication is covered there. The guide also describes SDK and CLI usage, which is useful when deciding whether your script should call an SDK or run CLI commands.